**Q: Is there any story of MagicSchool making a difference for special education teachers specifically?**

Anthropic's case study on MagicSchool recounts one. At a conference, a teacher approached founder Adeel Khan and told him that her colleague had quit, leaving her with numerous Individual Education Plans (IEPs) to complete in two weeks. She said MagicSchool's IEP generator, which drafts plans from teacher observations, prevented her from quitting too. Khan notes that such situations are not an uncommon story in public schools, and he says, "When we provide teachers this kind of support, it is life-changing for that teacher, but also for their students." MagicSchool is a K-12 AI copilot built with Claude.